**What's the simplest discipline for keeping Claude's thinking blocks valid over a long conversation?**

Go append-only. Models with preserved thinking, such as Claude Mythos 5.2, get a prefix check that compares `system`, `tools`, and earlier messages against what preceded each returned thinking block. Three habits satisfy it in a Claude API integration:

1. Return every assistant turn just as the API gave it to you. Thinking blocks with empty text go back too.
2. Construct `system` and `tools` a single time per conversation, then reuse that copy on each request.
3. Deliver any update as a new message at the end of the conversation, and keep it in place on later requests.

The third habit has two halves: removing an appended message later changes the history ahead of thinking that followed it.